**Can I carry `budget_tokens` over to Claude Opus 5?**

*My request code has set `budget_tokens` since an earlier model. I assume the worst case is that it gets ignored?*

The worst case is a failed request. On Claude Opus 5, `budget_tokens` returns a 400 error, so code that still sends it doesn't run against that model.

Claude Code's `/claude-api prompt-audit` command, which reads request code as well as prompts, caught this in Anthropic's support-desk example. Out of 10 findings, it listed this one first:

```text
1. budget_tokens returns a 400 on Opus 5 (support_agent.py:10). This code
   does not run against its own target model. Everything else here is
   quality; this one is an outage.
```

The remaining findings were quality problems.